A continuous-improvement engineer is building a review sheet and needs a column for every kind of problem that can be marked on a row of the plant's merged data. He asks how many kinds there are and what they are called.

The data-consolidate skill in Anthropic's Claude for Manufacturing plugin defines eight integrity flags, stored in each row's `integrity_flags`:

- `sign_convention` and `mixed_sign`, for `sales_orders` and fulfilment rows
- `end_before_start` and `duration_mismatch`, for `downtime_events`
- `ncr_part_differs` and `ncr_dated_before_wo`, for nonconformance reports on the `ncrs` tab
- `future_timestamp` and `units_conflict`, which apply to any tab

Because one row can carry several of these flags at once, his sheet needs to allow more than one mark per row.